**The cdp_url attribute in tools/browser.py (browser-use-demo)**

`cdp_url` is an attribute in `browser_use_demo/tools/browser.py`, the browser tool module of the browser-use-demo quickstart in the anthropics/claude-quickstarts GitHub repository. Before 10/6/25 its initialization was missing from the `__init__` method. The fix made on that date initializes `cdp_url` in `__init__`, which prevents an `AttributeError` in the cleanup method. The demo's changelog lists it alongside two path corrections made to the same file that day.